**My very first `helm install` of self-hosted Claude Managed Agents failed. Can I fix the values and rerun the same command?**

Not right away. When a first `helm install` of a self-hosted Claude Managed Agents chart fails on Kubernetes, run `helm uninstall` for that release before installing again. For the server release, named `cma-server` in the namespace `cma-server`, the sequence is:

```bash
helm uninstall cma-server --namespace cma-server
helm install cma-server kubernetes/server/chart --namespace cma-server -f cma-server-values.yaml --wait
```

If the failed release was the sandboxes one, its name is `cma` and its namespace is `cma`, so uninstall that instead. Run the install command from the top directory of the release archive, the download you request through your Anthropic account team.